**Which headers does a Claude API cost report request need?**

A developer pulling organization spend broken out by dimension may leave out `anthropic-version`, but cannot leave out the beta opt-in. The cost report at `GET /v1/organizations/analytics/cost`, named Get Cost By Dimension, is a beta endpoint, and each request has to include this header line:

```http
anthropic-beta: analytics-usage-cost-2026-08-24
```

Sending it does not lift the endpoint's other restriction: organizations with HIPAA readiness enabled cannot use the endpoint, and their API requests return a 400 error.